Real guest messages would make the best test material for a Claude-powered campsite reservation helper, and its developer has not yet checked whether they may be committed to the repository. He wants to know his choices if the answer turns out to be no.

When production inputs for an eval of a Claude app contain personally identifiable information (PII) or fall under a retention policy, three options remain:

- Store only identifiers in the repository and have the runner, the script that executes the app on each case, fetch the real inputs at eval time. Nothing sensitive lands on disk.
- Have the app's owner pull a sample and anonymize it personally.
- Rewrite each real input as a synthetic one that keeps its shape and difficulty but replaces the identifying content. The owner sees the rewrites before they are used.